**How long does the Sign in with Claude authorization code last?**

*Can I hold on to the `code` from the callback while the user fills in an onboarding form, and trade it in afterward? Could I reuse it later?*

Neither plan is safe. The `code` that `auth.claude.com` puts on your redirect URI works only once, and it expires after 5 minutes. A user who lingers on your form could outlast it, and a code that has been exchanged can't be used again.

Handle it immediately. Confirm that `state` matches the value in the browser's session, that `iss` is `https://identity.anthropic.com/users`, and that no `error` is present. As soon as those checks pass, have your back end exchange the code for an ID token at `https://auth.claude.com/v1/oauth/token`. These rules apply to Sign in with Claude as a Beta Service.